**Q: Our usual policy for a 503 is to queue the call and retry until we get a 200, even days later. Is that fine for the Claude API unlink endpoint?**

That policy is risky for `POST /v1/user_profiles/{id}/unlink`, used with Linked billing in the Claude Platform OAuth beta. Retrying with backoff works within a day of the first request, though it also ends any connection that the customer made in the meantime.

Past a day, a retry can come back `200` with an empty `revoked_connection_ids` list. It won't revoke what remains of the connections that the failed request ended, so they can retain OAuth tokens or billing access. A revocation request to `auth.claude.com` for each previously stored `connection_id` works at any time.